Scripts replace direct tool calls once async tools (beta, select models) are enabled in a Claude Managed Agents session. A script is a short piece of code that the agent writes and Anthropic's servers run. The script calls the tool, and the tool's result is delivered to the script that made the call. What the agent reads is the script's output. Calling a built-in, MCP or custom tool directly is not possible for the agent in such a session.